**Q: I heard engineers in Anthropic's research use AI for about 60% of their work. Doesn't that mean they hand off most tasks completely?**

The 60% figure is right, but the conclusion is mistaken. In Anthropic's internal studies, cited in its 2026 Agentic Coding Trends Report, engineers reported using AI in roughly 60% of their work and achieving significant productivity gains. They also reported being able to "fully delegate" only a small fraction of their tasks. The report calls this pattern "the collaboration paradox." It resolves the apparent contradiction by explaining that effective AI collaboration requires active human participation.